Turning a capability on does not dictate the moment it gets used. In Claude Managed Agents (beta), you pick which options an agent has among delegating to subagents, writing dynamic workflows (programs that run many agents in the background) and consulting an advisor model, and you may confine it to agents you list. When to use them is left to the agent. The tool for steering that decision is the agent's system prompt, which should tell it when a workflow run is called for.